**Code review question: a teammate overwrites `history` right after the compaction call, unconditionally. What should the Python loop do instead?**

Guard the swap with the stop reason. In a loop using on-demand compaction (Claude API beta), ordinary turns and the summarization call both go through `client.beta.messages.create` with `betas=["compact-2026-09-04"]` and the same model and `system`:

```python
summary = client.beta.messages.create(
    model="claude-opus-5-6",
    max_tokens=16000,
    system=SYSTEM,
    betas=["compact-2026-09-04"],
    messages=history,
    compaction={"type": "summarize"},
)
if summary.stop_reason == "compaction":
    history = [{"role": "assistant", "content": summary.content}]
```

Test `stop_reason` before looking for the `compaction` block. On success, the returned message replaces the history. When no summary comes back, leave `history` as it is and ask again after the next turn.